**Q: Which Claude model writes the chunk context in the contextual retrieval cookbook, and how hard is it to swap?**

The Claude Cookbook guide "Enhancing RAG with contextual retrieval" (published September 13, 2024) uses `claude-haiku-4-5`. Its Python code assigns the name to a `MODEL_NAME` variable at the start, so changing models as new ones are released is easy. It then initializes a client from the `anthropic` Python library, which it uses to generate the contextual descriptions that are added to each chunk:

```python
MODEL_NAME = "claude-haiku-4-5"

import os
import anthropic

client = anthropic.Anthropic(
    # This is the default and can be omitted
    api_key=os.getenv("ANTHROPIC_API_KEY"),
)
```

To use a different model, edit the value of `MODEL_NAME`.